**Q: I'm curious how the people behind the Claude for Healthcare contracts skill compare extraction models. What do they actually test?**

The authors run every candidate model against two adversarial corpora, with the same rubric and verified answer keys each time. The first measures paraphrase recall, meaning the facts that a keyword reader would miss. Its traps include a fact written as "carrying charge" instead of "late fee", indirection through defined terms, and negation traps. The second measures amendment-chain resolution: when a contract has been amended, does the answer assert a superseded term as if it were still current? The skill's README reports a score on each corpus for every model tested.